After a rollback from self-hosted Claude Managed Agents 0.20.0, an operator may notice that work expected on a schedule never starts. This is expected behavior on the older release, and it lasts until the next upgrade. Nothing has to be edited or deleted before the rollback to account for it. The feature that pauses this way, and that is safe to leave untouched, is scheduled deployments.